Whether to accept lower-confidence sources is a lawyer's call, and Anthropic's claude-for-legal privacy-legal plugin builds that into its Privacy Impact Assessment workflow. If the configured legal research tool comes back with little or nothing about a regime's assessment triggers (DPIA or risk-assessment) or lawful-basis rules, Claude's instruction is to say what turned up and halt, asking before drawing on web search or its own model knowledge. The pia-generation skill labels this requirement "No silent supplement."